**Data freshness of Get Plugin Usage**

`GET /v1/organizations/analytics/plugins`, the Claude API's Get Plugin Usage endpoint, typically has data available with a 1-day lag, although the lag varies by query. A request for a date that is too recent produces an error, and that error names the latest available day. Figures already returned may be revised by a few percent over the following days.